When a clinical trial protocol has just been set up with the clinical-trial-protocol skill from Anthropic's anthropics/healthcare repository on GitHub, its metadata shows the day it was created, marks it as initialized and lists no finished steps. The creation day is stored in YYYY-MM-DD format under `created_date`. The value "initialized" is stored under `protocol_status`, and an empty array, `[]`, under `completed_steps`. These starting values are written into `waypoints/intervention_metadata.json`, the JSON file produced by the skill's initialization step.